It's late afternoon, and a developer at a property-maintenance app holds a fresh token from AWS but has no authority to accept terms. The plan is to paste it into a shared channel for the admin to pick up tomorrow.

That plan fails twice. When access to zero data retention (ZDR) for end customers on Amazon Bedrock is requested with the AWS CLI, the response's `applicationToken` goes into this link:

```text
https://portal.anthropic.com/partner-login/aws#applicationToken=<application token>
```

The link must be sent to the admin as a secret, and it works for an hour. The request should therefore be made when the admin is ready.

Three things travel with the link: the AWS account ID, the Anthropic organization to sign in to, and the instructions for linking the account and accepting the terms. Once the Verification Portal opens, the admin has 10 minutes.